The last campaign at a language-learning company read like five unrelated announcements, and its growth lead wants the next one to build toward something. The email-sequence skill in Anthropic's Marketing plugin, from the knowledge-work-plugins repository, addresses this by having Claude define the sequence strategy before drafting any emails. It has four parts. The narrative arc is the story told across all emails, with its emotional and logical progression from first to last. Journey mapping assigns each email to a stage of the buyer or user journey: awareness, consideration, decision, activation or expansion. Escalation logic describes how each email's intensity, urgency or value builds on the previous one. The success definition names the specific action that signals the sequence has done its job and the recipient should exit.